**What timeline should I put in our change ticket for turning off the encryption key that Claude uses?**

Allow 1 hour. When you disable a customer-managed encryption key (CMEK) in your key management service, or remove Anthropic's access to it, the change can take up to 1 hour to apply. Requests in flight during that hour might still succeed, so a success in that window doesn't show that the change failed. After the window, the key is Unavailable and requests fail. Within about an hour of your disabling the key, Anthropic can no longer decrypt the data it protects. For the rollback step, list re-enabling the key or restoring access, and note that failed requests aren't retried and retention periods aren't paused.